**Every request in my tool-using agent is a prompt cache miss. The prompt text never changes. What else counts?**

*Claude API. I do adjust a few request settings per turn.*

Those settings are the likely cause. Three can make every request miss the cache when they vary between requests: `tool_choice`, the thinking configuration, and `output_config.effort`.

For `tool_choice`, you have two options. Keep it stable across requests, or place the `cache_control` breakpoint, the marker for where the cached part of the prompt ends, before the point where the variation occurs.

For the other two, hold the thinking configuration and the effort level constant for the life of a cached conversation. Choose those values on the first request and send the same ones on every later turn.